A subtitle-editing plugin warns users when a film script is too long for the chosen model. To get the numbers, its author wrote a nightly job that scrapes a web page of specifications, and the job breaks each time the layout changes.

Scraping is unnecessary, because Claude Platform has a programmatic route. The Models API lets code query a model's limits and capabilities, including those of Claude Sonnet 5.5 (`claude-sonnet-5-5` on the Claude API). The plugin can ask the Models API and base its warning on the answer.

For reference while testing, the published limits of Claude Sonnet 5.5 are a 1M-token context window and 128K max output tokens on the synchronous Messages API.